**We're on Claude Platform on AWS. Since that's Amazon, I assume Claude Fable 5 needs the `anthropic.` prefix there?**

It doesn't. Claude Platform on AWS selects Claude Fable 5 with the plain ID:

```
claude-fable-5
```

That same string works on four other platforms: the Claude API, Microsoft Foundry, Claude Models on Google Cloud (Google managed) and Claude Models on Google Cloud (Anthropic managed). Whichever of the two Google Cloud variants you use, the ID is identical.

The prefixes you are thinking of belong to Amazon Bedrock, which uses `anthropic.claude-fable-5`, and to Amazon Bedrock (bedrock-runtime), which uses `global.anthropic.claude-fable-5`.